Migrating an existing Claude Managed Agents (beta) agent to a different multiagent type can give it an ability that the request never mentioned. If the switch is to `multiagent_20261001` and the request says nothing about dynamic workflows, or passes `null` for them, the agent ends up able to start workflow runs. Creating a fresh agent of that type behaves the same way. The field to state explicitly in either request, whichever value is intended, is `workflows`.